"User Management (Create/List/Update)" is the Zoom plugin's rest-api example doc on managing Zoom users, and the first pitfall it names is "Page size vs plan limits." The doc gives no figures for either the page size or the plan limits. It also lists "List users with pagination" as a common task. The partner-built Zoom plugin for Claude lives in Anthropic's knowledge-work-plugins GitHub repository.